**How can my app tell when a Claude sign-in refresh token runs out? I was about to read `expires_in`.**

Read `refresh_token_expires_in` instead. In the token response for signing in with Claude, a Beta Service, that field holds the number of seconds until `refresh_token` expires, whereas `expires_in` is `3600`, matching the 1-hour access token.

Expect the field to be missing sometimes. It is absent whenever the response has no `refresh_token`, and a refresh token comes back only when the sign-in included the `offline_access` scope. Turn on **Offline access** on the app's **Permissions** tab before requesting that scope.

The `id_token` field is conditional in a similar way: it is returned only when `scope` includes `openid`.